**My manager asked what "outbound web identity federation" is for before we switch it on for Claude Platform on AWS. How do I explain it?**

It lets the platform's gateway obtain a token to pass along to Anthropic. The Claude Platform on AWS gateway calls `sts:GetWebIdentityToken` to mint a JWT (JSON Web Token), and it forwards that JWT to Anthropic. The call happens server-side, which is why it doesn't appear in your application code. Outbound web identity federation is the STS capability behind that call. You have to switch it on yourself because it is disabled by default on every AWS account. While it stays off, requests to Claude Platform on AWS fail with an error saying that federation is disabled.